**Post-incident review: refused replies in a chat history**

*Context.* An internal chat tool, written with the beta Rust SDK for the Claude API (crate `anthropic`), appended every reply to the conversation without looking at it.

*Finding 1: unconditional append.* The continuation line was correct in shape: Claude's returned message first, the new user turn second. The SDK's guidance, however, excludes three kinds of reply from the history: empty ones, refused ones and ones cut off in a tool call. The line now runs only after those checks pass.

```rust
let params = params
    .add_message(message)
    .add_message(MessageParam::user("And the second option?"));
```

*Finding 2: an assumed safety net.* The team expected client middleware to reroute refusals to another model. The Rust SDK ships no refusal fallback middleware. The replacement is server-side `fallbacks`, and a deployment on a platform lacking that feature must retry on the fallback model in its own code. Two other helpers are absent as well. With no tool runner, the tool-use loop is written by hand. With no MCP helpers, a program uses the MCP connector or declares the MCP server's tools as its own.

*Finding 3: no tests on the history code.* The SDK's mock, installed with `cargo add --dev anthropic --features test-util`, supplies canned replies:

```rust
let api = anthropic::transport::mock::MockHttpClient::new();
api.push_message(Message::mock("Hi"));
```

Tests pass `api.client()` to the chat code and inspect the history it produces from the queued reply.